**Questions and answers on the skills in WiX Stores Sales & CRO - Automations.app**

*How many skills does this Claude marketplace plugin have, and what do they cover?*
Ten, by the listing's count. Their stated coverage runs from email marketing, embedded signup forms, and spin-to-win and exit-intent popups to coupon profitability, checkout drop-off, product pages and mobile conversion rate optimization (CRO).

*Which skill reviews a category page or a gallery?*
`wix-stores-audit` does. It is intended for product, category, gallery or storefront diagnostics and scoped review when Wix Stores has been confirmed. Given an exact Wix Stores page, it ranks evidence-backed experiments for sales and signups.

*Can the plugin compare free shipping with a bundle?*
Both are offers that `wix-stores-discount-profit-calculator` covers, along with percentage coupons and no offer at all. For such offers the skill works out break-even conversion and contribution profit, compares expected orders, and checks discount stacking, which is more than one discount applying at once.

*Is there a skill for winning back past customers by email?*
Win-back is one of four flow types that `wix-stores-email-automations` plans. The other three are welcome, abandoned-cart recovery and post-purchase. These flows are permission-based and tied to a storefront URL, and the skill is used for triggers, delays, exits and duplicate-flow QA in Wix Automations.

*What if a business takes bookings as well as orders?*
For a business on both Wix Stores and Wix Bookings, `wix-stores-bookings-cross-sell` designs an opt-in cross-sell. Real order and booking events are mapped, while cancelled bookings and duplicate sends are excluded.